Each Friday, the sole developer at a small museum reads the week's transcripts from a cataloging agent and hand-edits its skill, the reusable instructions it follows when describing objects. One week the lesson is that a donor's ledger writes dates day-first. Another week it is a shelf-code convention nobody had written down. The edits always lag behind the discoveries.

The agent runs on Claude Fable 5, which does a good job of updating skills as it works, based on what it learns from the current task. The developer can let the agent revise the cataloging skill during the job, so the date convention is recorded when it comes up.

If the skill was first written for an older model, it deserves a review too: such skills are often too prescriptive for Claude Fable 5 and can degrade output quality.